Earnings Reviewer (`earnings-reviewer`) is a Claude Managed Agent template in Anthropic's `anthropics/financial-services` GitHub repository. Its inputs are an earnings call and company filings. From those it updates a financial model, and once the model is updated it drafts a note. The template's README condenses the sequence to "Earnings call + filings → model update → note draft." In the repository's table of managed-agent templates, it is listed under the equity-research vertical plugin.